**Q: Claude Code self-hosted orchestrator loops on `poll failed: self signed certificate in certificate chain — retrying in 1s`. Fix? And how do I know it worked?**

The orchestrator doesn't trust the certificate authority (CA) behind the certificate it received, as happens behind a TLS-inspecting proxy. Set `NODE_EXTRA_CA_CERTS` in the orchestrator's environment to a PEM file holding the proxy's root CA. Set it as well for the runners that your `spawn-runner` hook starts.

To confirm, check the orchestrator's `/healthz` body: `connected` should be `true`. The words between the colon and the dash in that log line come from the TLS library, so another certificate error can appear there. Self-hosted environments are in public beta on Team and Enterprise plans.